# Parsing a patent claim into chart elements

A patent claim chart compares a claim with a target one element at a time, so the claim must first be divided. The `/claim-chart` skill in the litigation-legal plugin of Anthropic's claude-for-legal repository makes this Step 1 of its patent workflow. Claude is told to split each asserted independent claim at commas or semicolons and number the elements `[1a]`, `[1b]`, `[1c]`. The numbering must stay stable because the skill treats it as the chart's spine.

Several parts of a claim need separate treatment. Whether the preamble, the claim's opening language, is limiting is a question of claim construction, and the skill cites *Catalina Marketing Int'l, Inc. v. Coolsavings.com, Inc.*, 289 F.3d 801 (Fed. Cir. 2002) on the point. Unless the construction order resolves it, Claude is to flag `preamble-limiting: unresolved`.

The transitional phrase affects whether additional, unrecited elements defeat infringement. The skill classes "comprising" as open, "consisting of" as closed and "consisting essentially of" as semi-open.

Every "means for [function]" phrase or non-structural functional term is handled as means-plus-function under §112(f). Its scope is the structure that the specification discloses, plus equivalents. Claude is to cite that structure by column and line, or flag `indefinite-112f` when the specification discloses none.

Asserted dependent claims refer to their parent and are charted only for their additional limitations, with real rows produced in Step 4 instead of a note that they "should be charted". Markush groups, Jepson claims, product-by-process claims and method-step order dependencies each receive a flag noting their unusual construction rules.

Claude is told to show the parse and get the user's confirmation before mapping. In the skill's words, "A wrong parse poisons every row below it."